**Q: I've got several agreements in Gmail from the past two weeks. I assume that when Claude reviews a contract with the Small Business plugin, it just grabs the newest match and starts reading?**

No, the instructions have Claude check with you first. The contract-review skill in Anthropic's Small Business plugin says that when multiple emails match its Gmail contract search, Claude should present a short list of the candidates. Each entry on that list shows the subject, the sender and the date. The skill also tells Claude to ask you to confirm which email you mean before it downloads anything. With an NDA from one sender and an SOW from another, for example, you would see both listed and choose the one to review.